**Checking whether someone used the sample server API key**

If self-hosted Claude Managed Agents ran with the publicly known sample key, look for signs of misuse: review agents and vault credentials for changes, and revoke unfamiliar environment keys. The logs are needed for that check, and restarting the server with a new key wipes them, so capture them beforehand. Docker Compose users run `docker compose logs --no-color > incident.log` in the running release's directory. On Kubernetes, the command is `kubectl -n cma-server logs -l anthropic.com/role=server --prefix --tail=-1 > incident.log`.